Skill scanning in Claude Desktop on third-party (3P) uses a model from the organization's model list to check user-added skills and plugins. The app's order of preference is Opus first, then Sonnet, then Haiku, then another model. The choice matters, because how well a scan detects a malicious skill or plugin depends on the model that runs it.